If you wonder how Claude Code handles permissions, what skills are available, how to use MCP, how to configure it for Amazon Bedrock, or what its limitations are, you can put the question to Claude inside Claude Code itself. Narrow questions bring back more detail. When the reply should come from the current documentation, ask Claude to check the Claude Code docs, as in "check the Claude Code docs: can Claude Code create pull requests?" Enterprise configurations, MCP integration, and advanced workflows are all within what it can explain.